Tool calls stop needing attention at three levels in the TypeScript reference loop for Claude Managed Agents (beta). A whole session's calls are cleared on `session.status_terminated` or `session.deleted`. A subagent thread's calls, found by `session_thread_id`, are removed on `session.thread_status_terminated` or on `session.thread_status_idle` with a stop reason other than `requires_action`, because a server-side close may appear only that way. A single call ends when its result arrives, and the `states` map marks it `"closed"`:

```typescript
case "user.custom_tool_result":
  states.set(event.custom_tool_use_id, "closed");
  break;
case "agent.tool_result":
  states.set(event.tool_use_id, "closed");
  break;
case "agent.mcp_tool_result":
  states.set(event.mcp_tool_use_id, "closed");
  break;
```